A client assertion in Claude Platform OAuth (beta) is a short-lived JWT, signed by your identity provider, that your back end sends to authenticate your OAuth app. It is the credential of JWT client authentication (RFC 7523), which applies at the pushed authorization request (PAR), token, and revocation endpoints. The values go in the `POST` body, because `auth.claude.com` rejects credentials in a URL query string:

```json
{
  "client_id": "YOUR_CLIENT_ID",
  "client_assertion_type": "urn:ietf:params:oauth:client-assertion-type:jwt-bearer",
  "client_assertion": "YOUR_JWT"
}
```

A confidential client can send `client_secret` in place of the two assertion parameters.